# Decision Guide: Where to Add Content When a Report Runs Short

The quality checklist for the initiating-coverage skill (equity-research plugin, Anthropic's anthropics/financial-services repository) sets a DOCX initiation report, which begins coverage of a company, at 30-50 pages and 10,000-15,000 words. Below 30 pages, it says to stop and add more content. Its other targets help locate the shortfall.

**If pages are low,** compare each section with its range. After the Table of Contents on page 2, Investment Thesis & Risks takes 3-5 pages, Company Overview 6-12, Financial Analysis & Projections 10-15 and Valuation Analysis 8-12.

**If words are low,** look at the two sections measured by word count. Assumptions needs 2,000-3,000 words that document all projection assumptions. Scenario Analysis needs 1,500-2,000 words with Bull/Base/Bear parameters.

**If tables number fewer than the 12-20 target,** confirm that these required ones exist:

- comparable companies, with a statistical summary of max/75th/median/25th/min
- the DCF (discounted cash flow) calculation, 30-40 rows
- the WACC (weighted average cost of capital) calculation, 8-10 rows
- two sensitivity tables
- 2-3 additional financial or competitive tables

**If charts are below 25-35,** count only embedded PNG/JPG image files, since text descriptions do not qualify.

**If the counts are met but the exhibits sit together at the back,** redistribute them. Charts and tables are to be interspersed throughout the report.

**If the report stops after the analysis,** add the appendices, which include a Data Sources & References page.